Ashu Singhal, co-founder of the biotech R&D platform Benchling, described how error-prone data transcription is: "Almost always in these external study data transcription processes there's some data error that happens." Anthropic's case study says Benchling significantly reduces these errors by automating the transcription with Claude in its Data Entry Assistant. It adds that the assistant helps prevent mistakes that would otherwise cascade through the research process.